Imagine a Go job that streams a long product description from Claude and passes the whole text along afterward. With the Claude API Go SDK, it opens the stream, schedules the close, loops over events while folding each one into an initially empty `anthropic.Message`, and inspects the stream's error. Only after those steps does it read the finished response, which sits in `message.Content`.

```go
stream := client.Messages.NewStreaming(ctx, params)
defer stream.Close()

message := anthropic.Message{}
for stream.Next() {
    if err := message.Accumulate(stream.Current()); err != nil {
        log.Fatal(err)
    }
}
if err := stream.Err(); err != nil {
    log.Fatal(err)
}
// read message.Content here
```